# Code review: team settings for Claude Code on Claude Models on Google Cloud (Anthropic managed)

The change moves a team's Claude Code to the Claude API that Anthropic runs through the team's Google Cloud project. Its author plans to deliver this block through server-managed settings, and reports that a test machine prompts for login.

```json
{
  "env": {
    "CLAUDE_CODE_USE_ANTHROPIC_GOOGLE_CLOUD": "1",
    "ANTHROPIC_GOOGLE_CLOUD_PROJECT": "my-project-id",
    "ANTHROPIC_GOOGLE_CLOUD_WORKSPACE_ID": "wrkspc_01ABCDEFGHIJKLMN",
    "CLAUDE_CODE_USE_BEDROCK": "1",
    "CLAUDE_CODE_USE_VERTEX": "1"
  }
}
```

**Blocking: delivery method.** Claude Models on Google Cloud (Anthropic managed) doesn't support server-managed settings. To enforce the block, put it in a managed settings file on each developer's machine.

**Blocking: leftover provider variable.** When Claude Code asks for a login, or the `API provider` line in `/status` lacks `on Google Cloud`, delete `CLAUDE_CODE_USE_BEDROCK`. The same goes for `CLAUDE_CODE_USE_FOUNDRY` and `CLAUDE_CODE_USE_ANTHROPIC_AWS`, so search shells and other settings files for all three.

**No change needed.** `CLAUDE_CODE_USE_VERTEX` may remain set, and `CLAUDE_CODE_USE_ANTHROPIC_GOOGLE_CLOUD` already has the required value, `1`.

**Please verify.** On the test machine, `claude --version` must print 2.1.307 or later.

**Tell the team before rollout.** Besides server-managed settings, this provider doesn't offer Channels, cloud sessions, Remote Control, MCP connectors from claude.ai, the `/import` and `/design-sync` commands, or Fast mode in Claude Desktop's Code tab. Other gaps and partially supported features appear on the **Google Cloud (Anthropic managed)** tab of the feature availability summary.